# Choosing an API for Claude usage and cost reporting

Anthropic offers three ways to pull token usage and spending data programmatically. The right one depends on whether the integration is new and how much you want to change today.

**You are building a new report.** Look first at the Usage and Cost Analytics API, which launched in beta on October 29, 2026. Requests need the `analytics-usage-cost-2026-08-24` beta header. It has two endpoints:

- `/v1/organizations/analytics/usage`
- `/v1/organizations/analytics/cost`

Together they report token usage and cost, and they serve both Claude Console organizations and Claude Enterprise organizations.

**You need to know where the spending comes from.** The same API can narrow results with filters and break them into groups. Its dimensions include model, workspace, API key, and the user or service account behind each request. A finance team that wants cost per workspace can group by workspace, and an engineer investigating one key's token consumption can filter by that API key.

**You already call the Usage and Cost API.** That older API, whose name lacks the word "Analytics", became a legacy API on October 29, 2026. It remains supported, so a working job does not have to move immediately. The guide "Migrate from the Usage and Cost API" covers the switch when you are ready.

**You already call the Claude Enterprise Analytics API for usage or cost.** Four of its endpoints received the legacy label on the same date: `usage_report`, `cost_report`, `user_usage_report`, and `user_cost_report`. These also stay supported, and their guide is "Migrate from the Claude Enterprise usage and cost reports".

The trade-off for an existing integration is between a supported legacy API and a newer API that is still in beta.